**Q: Why does an invention screen care whether we could spot someone copying us? Isn't a patent worth having either way?**

The `/ip-legal:invention-intake` skill in Anthropic's claude-for-legal ip-legal plugin takes the view that it may not be. Its Screen 5, detectability, asks whether you could tell if a competitor infringed the invention. Something practiced in secret, such as server-side processing, back-office operations or internal manufacturing techniques, may be better protected as a trade secret than as a patent. The skill puts the trade-off this way: "Publishing a patent on an undetectable invention is giving it to competitors in exchange for an asset you can never enforce."